**My credential made in the Claude Console fails on a form-encoded request**

*I added an environment variable credential to a vault through the Console. My client posts the secret as a form field, and the service says authentication failed. The key itself is fine. Any ideas?*

Console-created environment variable credentials for Claude Managed Agents (beta) enable header injection only. The sandbox holds a placeholder for the secret, and your client puts it in the request body, where substitution is off. The placeholder goes through literally, and the service answers with its own authentication error.

You can enable body injection in the Console form when creating the credential, or update the existing one with:

```json
{"injection_location": {"body": true}}
```

Updates merge field by field, so header injection remains enabled.